Who finishes and publishes a chart that Claude has built in a Flourish account? The user does, and both jobs, final polish and publishing, take place in Flourish. Claude's part covers choosing a template, preparing the data, creating the visualization and returning an edit link. This division of work is set out in the Claude marketplace listing for the Flourish Connector.